**An empty run ID on a workflow event**

A Go client of Claude Managed Agents (beta) may see `""`, a Python or Rust client `None`, a Ruby client `nil`, or a Java client `Optional.empty()` where a `wrun_…` value normally sits. This happens only on `workflow_run.error`, and it means no workflow run (execution of an agent-written multi-agent program) was created. All other `workflow_run.*` events carry a real ID. The field is `workflow_run_id`, named `WorkflowRunID` in C# and Go, `workflowRunId` in Java, and `workflowRunID` in PHP.